Registering an OpenTelemetry tracer provider in your application is what turns on tracing in the Anthropic Java SDK. From then on, every request that the SDK sends to the Claude API gets its own span, which is OpenTelemetry's record of a single operation. The provider comes from the application, so registration is the condition for spans to appear. Getting those spans into an observability platform is covered in Anthropic's guide "Set up OpenTelemetry with the Anthropic SDK."